The initial Skills Over MCP charter was formalized on 2026-04-14 from the README of the experimental-ext-skills repository in the modelcontextprotocol GitHub organization. That README had served as the de facto charter of this Model Context Protocol (MCP) group on agent skills before the MCP charter process was established through the proposal SEP-2149.